The central agent team, as defined in the CONTRIBUTING-skills.md template of Anthropic's single-agent-loop-kit repository, is the group responsible for the shared parts of an agent that many teams contribute to. It owns three things. The first is the system prompt, which nobody else edits. The second is the shared end-to-end eval, the test that scores the agent as a whole. The third is the review of new skills, tools and evals before they ship.